**Marketplace lookup fails with 400 for one ID and 404 for another. How do I tell them apart?**

The Claude Enterprise Plugins API separates a malformed ID from one it can't find for you. A `marketplace_id` that lacks the `marketplace_` prefix returns `400`. Passing a name such as `engineering-tools`, or a `plugin_` ID, would trigger that.

An ID with the right prefix returns `404` if it does not resolve or if it belongs to another organization, so the status alone doesn't distinguish those two cases. To find valid IDs, call `GET /v1/organizations/plugin_marketplaces` with the `read:plugins` scope. They look like `marketplace_01VbNcMxZaSdFgHjKlQwErTy`.